Tuition reimbursement, conference policy and professional development budget are filed under Growth, while conflicts of interest, harassment policy and the code of conduct are filed under Conduct. Per diem, booking policy, expense reporting and the approval process sit in Travel. Coworking, equipment stipend, remote locations and WFH policy sit in Remote Work. All four groupings are among the common policy topics listed by policy-lookup, a skill in Anthropic's human-resources plugin.